**Q: Under a burst of large uploads, some of my requests through srt-proxy come back 503 `decider_unavailable` even though my decider is running. Could body inspection be the reason?**

It could be. `srt-proxy`, the standalone proxy of Anthropic's Sandbox Runtime, holds at most 64 MiB of request bodies at once for the decider, the external process that allows or denies each request. Each body is counted at its Content-Length, or at the `max` of the `need_body` when there is no Content-Length. A `need_body`, the decider's request to see a body, that would take the total past 64 MiB is refused with 503 `decider_unavailable` rather than queued. The same code also appears when no verdict arrives within 5 seconds.